The team behind a freight-quoting tool reaches Claude through Amazon Bedrock. A developer upgrading it to Claude Sonnet 5.6 is about to copy the model name `claude-sonnet-5-6` from a colleague's script, which talks to the Claude API directly.

That name belongs to other platforms. Amazon Bedrock identifies Claude Sonnet 5.6 with its own string:

```text
global.anthropic.claude-sonnet-5-6
```

This ID is for the Bedrock endpoint called `bedrock-runtime`, which serves the `InvokeModel` and `Converse` APIs. A quoting tool that already calls either of those APIs replaces its current model ID with the string above.

Amazon Bedrock should not be confused with Claude Platform on AWS. The two use different IDs for the same model: Claude Platform on AWS takes the plain `claude-sonnet-5-6`, as the Claude API does, while `bedrock-runtime` takes the form that begins with `global.anthropic.`.